`mcp-gateway-mapping` is a planning skill included in MCP Connections - Automations.app, which Automations.app lists in the Claude marketplace. It plans how an authorized platform can act as MCP host/client to an external server and then present explicitly approved capabilities to downstream agents. The plan does this without conflating credentials or server roles.